A leaner response body at the same token count is what a developer gets by trimming search blocks that Claude's filtering code has already used. With dynamic filtering, Claude runs web searches from code execution and works from what the code outputs. The nested `server_tool_use` blocks and their paired search results are not what Claude reads, so removing them cannot lower token usage. The Claude API omits these pairs, for code execution calls that completed in the same response, when the web search tool sets `"response_inclusion": "excluded"`. The parameter needs `web_search_20260318` or later and defaults to `"full"`.